**I'm building a voice assistant, so latency is everything. That alone justifies pre-warming the prompt cache, right?**

It satisfies one condition of three. Pre-warming on the Claude API (a `max_tokens: 0` request that writes the cache early) pays a cache-write charge now in exchange for lower time to first token (TTFT) on the next real request. The trade works when all of these hold:

1. Users notice first-request latency. Voice, chat and other interactive apps qualify, and background jobs don't.
2. The shared prompt prefix is large enough that writing it cold is noticeably slow.
3. You have a moment before traffic arrives to send the call, such as app startup, worker boot, post-deploy or the start of a scheduled window.

A voice app with a short system prompt fails the second test and should skip it.